A site reliability engineer on a team that manages all its cloud resources as code wants to build the whole gateway setup that way, and he assumes one run will finish the job. In the Claude apps gateway on AWS example, located at `examples/gateway/aws` in the anthropics/claude-code repository, the `terraform/` directory provisions the full architecture. It does so with a two-pass apply, meaning the apply happens in two rounds rather than one. The details are written up in `terraform/README.md`, so that is the file he should open before running anything. The architecture covers ECS on Fargate or EKS, Amazon RDS for PostgreSQL, AWS Secrets Manager and IAM-role auth to Amazon Bedrock. These files are a working example to adapt, not a supported production deployment.